To save effort, the engineer behind a trade-show organizer's booth-allocation assistant wants one line in her change ticket: "remove leftover Kubernetes secrets." Her reviewer asks which ones, when, and on what condition.

For a Claude Enterprise MCP tunnel on Helm, the cleanup after a domain or ID correction treats them separately:

- **Step 1:** Any `tunnel-setup` Secret is deleted, alongside an Owner revoking the setup tokens obtained for the correct tunnel. This step is always done.
- **Steps 2 and 3:** If another tunnel was involved, certificate authority (CA) fingerprints are compared and credentials on that tunnel are revoked.
- **Step 4:** The old connect token Secret, whose name was recorded from `tunnel.connectTokenSecret`, is deleted only if a new connect token replaced it.

The ticket needs two deletion lines, one of them conditional, plus a note that the `mcp-tunnel` Secret stays.